A sales manager at a software reseller tracks deals in Pipedrive, while his company takes payments through Stripe and Mollie. Before he tries Claude on this work, he wants to know whether both sides can be connected.

Both are covered by AnythingMCP, a plugin in the Claude marketplace whose ready-made connectors turn business APIs into tools that Claude can use. Its payments and finance connectors include Mollie, GoCardless, Adyen, Wise, Stripe, Bundesbank and VIES VAT validation. Its CRM and sales connectors include Pipedrive, Zoho, Close, Attio, Apollo and HubSpot. Each ready-made connector is added with one click, so the manager can add Pipedrive, Stripe and Mollie without writing connector code. These two groups are part of the 180+ ready-made connectors that the AnythingMCP listing describes.